**Q: New to the Claude API here. Can someone show me Python that refuses to send an uploaded file to Claude if it's too big?**

Set your own limit, count the request's input tokens with `client.messages.count_tokens()`, and send only when the count isn't over the limit. This example uses Claude Opus 5.5:

```python
MAX_INPUT_TOKENS = 200_000  # your limit

# messages is the request to summarize the user's PDF
count = client.messages.count_tokens(model="claude-opus-5-5", messages=messages)

if count.input_tokens > MAX_INPUT_TOKENS:
    print("This file is too long. Try a shorter one.")
else:
    response = client.messages.create(
        model="claude-opus-5-5", max_tokens=4096, messages=messages
    )
```

Both calls name the same model, because a count is right only for the model named in the call. The PDF in the counted `messages` must be base64, since files sent by URL or file ID can't be counted.